Kwame wants one thorough check of his web app's routes for forgotten login checks, spread over many agents, but he doesn't want to alter how hard Claude Code works for the rest of the session.

Adding the keyword `ultracode` to a single prompt does this. Claude Code highlights the word, and Claude writes a dynamic workflow script for that task rather than working through it turn by turn. The session's effort level stays as it was.

```text
ultracode: audit every API endpoint under src/routes/ for missing auth checks
```

Writing "use a workflow" or "run a workflow" counts as the same opt-in. The keyword decides only how the work is structured. Each agent's tool calls still face the same permission checks and sandboxing as any other tool call in his session.